Revenue for five regional warehouses has to appear as separate trend lines on one graph, and the logistics planner doesn't want to pick a color for each. `createLineChart(canvasId, labels, datasets)`, from the `/build-dashboard` skill in the data plugin of Anthropic's knowledge-work-plugins repository, builds a Chart.js `type: 'line'` chart from several datasets and styles each one automatically:

```javascript
datasets: datasets.map((ds, i) => ({
    label: ds.label,
    data: ds.data,
    borderColor: COLORS[i % COLORS.length],
    backgroundColor: COLORS[i % COLORS.length] + '20',
    borderWidth: 2,
    fill: ds.fill || false,
    tension: 0.3,
    pointRadius: 3,
    pointHoverRadius: 6,
}))
```

The index `i % COLORS.length` walks through the `COLORS` palette and wraps around when series outnumber colors. The background uses the line's color with `'20'` appended. Points have radius 3 and grow to 6 on hover. The area under a line stays unfilled unless he sets `fill` on that dataset.